Whether an app joins or starts a meeting decides which field, besides `userName`, it must provide to the React Native wrapper of the Zoom Meeting SDK. Joining cannot omit the meeting number but can omit the Zoom access token, and for starting the reverse holds. The Zoom plugin in Anthropic's knowledge-work-plugins repository names these fields `meetingNumber` and `zoomAccessToken`.

```ts
joinMeeting(config)   // meetingNumber required, zoomAccessToken optional
startMeeting(config)  // zoomAccessToken required, meetingNumber optional
```